**Worked Example: One Polling Run Against the Activity Feed**

A collector copies the Compliance API's Activity Feed, its log of organization events, into a security information and event management (SIEM) system. It holds a cursor from its previous run and now needs everything newer.

**Step 1: walk forward.** The collector pages by `before_id`, starting from the saved cursor, and reads `has_more` on each response.

| Response | `has_more` | Action |
| --- | --- | --- |
| First | `true` | Keep walking |
| Second | `true` | Keep walking |
| Third | `false` | Stop; the present has been reached |

The `first_id` of the third response becomes the new cursor. This walk covers catching up only; a complete loop also handles the initial backfill and the safety conditions on persisting the cursor.

**Step 2: read the order correctly.** Activities arrive newest first. Two of the records share a `created_at` value, and their order is settled by activity ID.

**Step 3: join.** The collector matches each `Activity` record to SIEM data on five fields: `actor.user_id`, `actor.email_address`, `actor.ip_address`, `actor.user_agent`, and `created_at`.

**Step 4: interpret.** One record shows that a user created a chat, and an analyst asks what the chat said. The feed cannot answer, since it holds resource events and carries no prompt or response text. For Claude Enterprise content, message bodies come from the chat and message endpoints with a Compliance Access Key carrying `read:compliance_user_data`. For Claude Console workloads and Claude API workloads authenticated with an API key, the Compliance API exposes no message content, except flagged messages returned by the Safety Cases API.